**When the old assistant only gives a summary**

Marcus, a paralegal, asked his previous AI service what it knew about him and received three vague sentences. His firm's Claude Team organization uses the legacy memory experience. For a memory import into Claude, Anthropic recommends a prompt written to get all context in one chat:

```
I'm moving to another service and need to export my data. List every memory you have stored about me, as well as any context you've learned about me from past conversations. Output everything in a single code block so I can easily copy it. Format each entry as: [date saved, if available] - memory content. Make sure to cover all of the following — preserve my words verbatim where possible: Instructions I've given you about how to respond (tone, format, style, 'always do X', 'never do Y'). Personal details: name, location, job, family, interests. Projects, goals, and recurring topics. Tools, languages, and frameworks I use. Preferences and corrections I've made to your behavior. Any other stored context not covered above. Do not summarize, group, or omit any entries. After the code block, confirm whether that is the complete set or if any remain.
```

The prompt forbids summarizing, grouping or omitting entries, and it asks the service to confirm whether the set is complete. Marcus then pastes the result into Claude's import flow, which is experimental and may not incorporate every memory.